**Q: Quick one: our tool descriptions were hill-climbed on one Claude model, and another team will use them with a different one. Do I repeat the whole loop?**

One run is what's called for, not a full loop. When an artifact tuned with `/claude-api hillclimb` will serve more than one model, re-run the winning version once on the other model or models before you recommend it. Report the numbers per model so each result is visible separately.

Don't skip this on the assumption that better descriptions help everywhere. Failures are model-dependent, and a win measured on one model doesn't transfer by default. Until the second-model check is done, your eval delta describes only the model that you climbed on.